The tool runner, the beta helper that automates Claude's agentic tool-use loop, ships in seven of Anthropic's SDKs. They are the Python SDK, the TypeScript SDK, the C# SDK, the Go SDK, the Java SDK, the PHP SDK, and the Ruby SDK. In each of them, a developer defines tools using the SDK's helpers and then lets the runner execute them when Claude calls them.